**All agents or just a few?**

*Our team creates new agents on our self-hosted Claude Managed Agents server most weeks. I worry we'll forget to add them to risk detection. Is there a way to avoid that?*

Turn risk detection on for all agents, which is the recommended practice. Risk detection is the daily check in which Claude reviews agent sessions and reports risky behavior, and during setup you choose which agents it covers. When it's enabled for all agents, any agent you create afterward is reviewed automatically, so nobody has to remember to add each new one.